**Honest question, because our team loves emoji: is the Slack plugin's `draft-announcement` command going to cover my announcement in them, or leave them out?**

Neither. The `draft-announcement` command in the partner-built Slack plugin (anthropics/knowledge-work-plugins) tells Claude to include relevant emoji sparingly, and it gives the purpose as aiding scanning. It offers three examples, each matched to a kind of content:

- `:mega:` for announcements
- `:calendar:` for dates
- `:point_right:` for action items

Those three are examples, introduced with "e.g.", so the command does not restrict Claude to them. The guidance asks for emoji that are relevant to the content and few in number.